At 3 a.m., when nobody at a drone mapping company is online, its Claude Tag transcripts still gain messages with the `user` role. The developer has been guessing their origin from the time of day and wants something firmer.

In Claude Tag, messages can reach a session outside a person's turn. They come from other Claude sessions or from other bots' Slack posts. The Compliance API remote session endpoints (Claude Enterprise) return most of these as `user` messages carrying a `delivery` object. That object says how the message arrived and, where it was recorded, who sent it.

The viewer should check each `user` message for `delivery` and show what it holds, allowing for a missing sender. Two limits apply: most such messages have the object, not all, and a message without it is not necessarily from a person.